Priya's team builds a customer support agent on Claude Platform, and every time someone changes its setup, they record the change by hand in a shared spreadsheet. The spreadsheet drifts out of date, and nobody can say with confidence what the current configuration is. She wants the setup to live in files that the team reviews like any other code.

The Anthropic CLI, the command-line tool invoked as `ant`, fits this need through its `ant apply` command. Version 1.30.0, released on 2026-09-03, added `ant apply` for managing five kinds of resources as code: agents, skills, environments, memory stores and deployments. Priya needs version 1.30.0 or later of `ant` to have the command. With it, her team can keep those definitions in their repository and retire the spreadsheet.